# File uploads and failed deletions in the Claude Compliance API activity feed

The Claude Compliance API exposes an activity feed at `GET /v1/compliance/activities`. It returns a paginated list of activity objects for the authenticated tenant, and each object describes one thing that happened. Two activity types that concern files in Claude projects show how these objects are built.

## The common envelope

Claude project activities, like the activities for RBAC (role-based access control) custom roles, always name an `actor`. The actor is one of several shapes, among them APIActor, UserActor and UnauthenticatedUserActor. Five more fields are optional: `type`, `id`, `created_at`, `organization_id` and `organization_uuid`. The last two can also be null.

## A file arrives

When a file is uploaded to a Claude project, the feed records `claude_project_file_uploaded`. The object identifies the file with `claude_file_id` and the destination with `claude_project_id`. Three further fields are optional and nullable:

- `filename` is a string.
- `purview_sensitivity_labels` takes one of four shapes: Found, NotApplicable, Unreadable or NotChecked.
- `inference_hooks_not_checked_reason` is `"circuit_breaker_tripped"`, `"failed_open"`, `"unspecified"` or null.

## A deletion fails

A request to delete a file from a project does not always succeed, and the failure has its own type, `claude_project_file_deletion_failed`. Its `claude_project_id` is a required string. Its `claude_file_id` holds the tagged ID (an identifier with a readable prefix, such as "claude_file_01HX...") of the file that was not deleted.

The two types treat `claude_file_id` differently. On an upload it is a required string, while on a failed deletion it is optional and may be null. A consumer that joins failures to earlier uploads by file ID must therefore handle failures that carry no file ID at all.